`nothing was done` and `behind your organization's agent proxy`, appearing together in one error, mean that Anthropic refused Claude's call to one of the built-in session tools in a Claude Code session behind the self-hosted Agent Proxy. An example is Claude trying to start a session in an Anthropic-hosted environment. Both phrases have to be present for this reading to apply. To get a session running in another environment, start it yourself at claude.ai/code.